The thermal simulations for four heat sink layouts finished on Monday. The analyst who ran them expects to spend the next day or two copying results into a table and writing paragraphs, and she wonders whether that part can be handed off.

The `trade-study-report` skill in Claude for Manufacturing rests on exactly this split: "The analysis is the expert work; the memo is assembly." By its account, an engineer runs the simulations and then loses a day or more turning results into a document. That means assembling scores, writing up the reasoning, formatting a table, and defending it the first time someone asks "what if cost mattered more?" The skill does that assembly. She keeps the simulation work, hands over her weighted matrix of criteria and options together with the results, and gets back a decision memo and scored comparison.